**A warning about customer names and deadlines on a quality page**

Customer names and notification deadlines appear on a plant's Quality Register, so the person who receives its link is warned: "Internal: it lists customer names and notification deadlines. Check who you share it with." That warning, called the sensitivity line, follows the URL and the words "Private to you until you share it." The terms "shared" and "posted" are ruled out when describing the page. This wording is what Claude for Manufacturing's `ncr-writeup` skill, which writes nonconformance reports, has Claude use once the register has been updated.